The `user` scopes of Zoom Contact Center are the granular OAuth scopes for single user profiles. The Zoom plugin in Anthropic's knowledge-work-plugins repository lists `contact_center:write:user:admin` for creating a profile, `contact_center:read:user:admin` for getting one, and `contact_center:delete:user:admin` for deleting one. `contact_center:update:user:admin` serves two endpoints, Update a user's profile and Update a user's status. List users' profiles is not covered by the `user` read scope; it has its own, `contact_center:read:list_users:admin`.